**How to draft, test and compare prompts in the Claude Developer Console**

Three Developer Console features released in 2024 cover successive stages of writing a prompt for Claude. Suppose you need a prompt that sorts support tickets by topic.

1. **Draft the prompt.** Start with the prompt generator, a tool added to the Developer Console on May 10, 2024. It helps you guide Claude to produce a high-quality prompt tailored to your specific task, in this case ticket sorting.

2. **Produce test cases.** A draft needs inputs to try. Since July 9, 2024, the Developer Console has been able to generate test cases for your prompts automatically, using Claude to write them.

3. **Compare candidates.** When you have two versions of the ticket prompt, use output comparison mode, also released on July 9, 2024. It places the outputs from different prompts side by side, so you can read how each wording handled the task and keep the better one.

Once the prompt goes into an application that calls the Claude API, two other Console areas help you watch it. The Usage and Cost tabs, added June 27, 2024, break down API usage and billing by dollar amount, token count, and API key. The Rate Limits tab, which shipped on the same date, displays your current API rate limits.